During a code review at a bike-rental company, someone notices the string `mcp-client-2025-04-04` in the Python module that lets Claude reach a remote dock-availability tool server. Nobody remembers why it is there.

The string is a beta header for the MCP connector, the Claude Platform feature that connects the Messages API to remote Model Context Protocol (MCP) servers. The connector is still in beta, and the Python SDK passes its header through the `betas` argument of `client.beta.messages.create`. The version the team found, `mcp-client-2025-04-04`, is the previous one and is deprecated.

Two later values appear for the feature. Its metadata lists the beta header `mcp-client-2026-11-21`, while Anthropic's basic Python example, which runs on `claude-opus-5-6`, passes this:

```python
betas=["mcp-client-2025-11-20"]
```

The reviewer flags the deprecated string for replacement.